**Q: What type does `.with_raw_response` return in the Anthropic Python SDK, and does anything change when I move to `AsyncAnthropic`?**

Methods called through `.with_raw_response`, the property that exposes the raw HTTP response, return an `APIResponse` object. Its `.http_response` attribute holds the underlying `httpx2.Response`.

With the async client you get an `AsyncAPIResponse` instead, and four of its methods must be awaited: `.parse()`, `.read()`, `.text()`, and `.json()`.

```python
import asyncio
from anthropic import AsyncAnthropic

client = AsyncAnthropic()


async def main() -> None:
    response = await client.messages.with_raw_response.create(
        max_tokens=1024,
        messages=[{"role": "user", "content": "Hello, Claude"}],
        model="claude-opus-5-6",
    )
    message = await response.parse()
    print(message.content)


asyncio.run(main())
```

When porting synchronous code, add `await` to those four calls as well as to the request.